**Which denominator normalizes a pixel from Claude when the API did the resizing?**

*Reviewing a colleague's Python. Candidates: upload size, resized size, padded size.*

The resized size is correct. Claude's coordinates are positions in the image after server-side resizing, so compute those dimensions from the upload size and divide x and y by them. The last two statements below do the normalization.

```python
import math

def count_image_tokens(width, height):
    return math.ceil(width / 28) * math.ceil(height / 28)

def resized_size(width, height, max_edge=1568, max_tokens=1568):
    def fits(w, h):
        return (
            math.ceil(w / 28) * 28 <= max_edge
            and math.ceil(h / 28) * 28 <= max_edge
            and count_image_tokens(w, h) <= max_tokens
        )

    if fits(width, height):
        return (width, height)
    if height > width:
        resized_h, resized_w = resized_size(height, width, max_edge, max_tokens)
        return (resized_w, resized_h)
    aspect_ratio = width / height
    lo, hi = 1, width
    while lo + 1 < hi:
        mid = (lo + hi) // 2
        if fits(mid, max(round(mid / aspect_ratio), 1)):
            lo = mid
        else:
            hi = mid
    return (lo, max(round(lo / aspect_ratio), 1))

def to_relative_coordinates(x, y, original_width, original_height,
                            max_edge=1568, max_tokens=1568):
    resized_w, resized_h = resized_size(original_width, original_height, max_edge, max_tokens)
    return (x / resized_w, y / resized_h)
```

Check that the limits match the called model: 1568 and 1568 for the standard resolution tier, `max_edge=2576` and `max_tokens=4784` for the high-resolution tier.